Every Monday, Anselm answers roughly the same questions for a chain of bakeries: sales by shop, repeat customers, waste. The slow part has always been working out again which warehouse table holds which business idea. He wonders whether an assistant would have to rediscover all of that each week.

The Data Engineering plugin, listed in the Claude plugin marketplace, caches two things as it works: the patterns it discovers and table-to-concept mappings. A table-to-concept mapping links a warehouse table to the concept it represents, such as which table stands for customers. According to the plugin's marketplace listing, this caching makes repeated analysis faster over time. For Anselm, the tables identified while answering one Monday's natural-language questions can be cached for the next round. He keeps asking his questions in ordinary language, and the plugin stores what it discovers.